The `enforcement_status[]` filter finds Claude API user profiles whose restrictions or bans were never announced by webhook. In the organization webhooks beta, where user profile events aren't being sent, an action gets no `user_profile.enforcement_action_opened` event if it opened before Anthropic turned on delivery for your organization or before you registered your endpoint. The profile still shows it. List profiles with both values:

```
enforcement_status[]=restricted
enforcement_status[]=banned
```

Continue until `next_page` is `null`, because a response might hold fewer profiles than `limit`, or none, while more remain.